**A project template with one Amazon checkbox**

An agency that builds booking sites for campgrounds keeps a TypeScript starter template, and a developer is adding Claude-written site descriptions to it. Her setup script offers a single "Amazon" choice that installs one package for every customer.

The script needs two choices, since Anthropic publishes separate npm packages for two different platforms on the AWS side. Customers on Amazon Bedrock get the package containing `AnthropicBedrockMantle` (for the `bedrock-mantle` endpoint) and `AnthropicBedrock` (for the `InvokeModel` API on the `bedrock-runtime` endpoint):

```bash
npm install @anthropic-ai/bedrock-sdk
```

Customers on Claude Platform on AWS get the package containing `AnthropicAws`, which is available in beta:

```bash
npm install @anthropic-ai/aws-sdk
```

For that second branch, her script also asks for a workspace ID, which `AnthropicAws` takes as `workspaceId` in its constructor or from `ANTHROPIC_AWS_WORKSPACE_ID`.